Kwame, a data analyst who writes his pipelines in Rust, sent a bulk job of survey comments to Claude. He keeps calling `retrieve` on `client.beta().messages().batches()`, gets a `BetaMessageBatch` back, and still wants the individual answers.

Those come from a different method of the beta message batches resource in the Anthropic Rust SDK. `client.beta().messages().batches().results(BatchResultsParams)` sends `GET /v1/messages/batches/{message_batch_id}/results`. Awaiting it returns a `JsonlStream<BetaMessageBatchIndividualResponse>`, which is a JSONL stream whose items are individual responses. It is neither a single value nor a `Page`, the type that `list` returns, so Kwame's code should be written for a stream. Because he calls through `client.beta()`, the item type has the `Beta` prefix; the non-beta `client.messages().batches().results` yields `MessageBatchIndividualResponse` items.